**Q: Every test case has a score now. How do I turn the pile into one number for the prompt?**

Average them. In Claude Academy's course on Claude with Google Cloud's Vertex AI, the average score across all test cases serves as an objective metric for a prompt's performance and a concrete number to focus on improving. The Python example loops over the dataset with `run_test_case`, a function that runs the prompt on one test case, grades the output and returns a dictionary containing `"score"`:

```python
from statistics import mean

def run_eval(dataset):
    results = []
    for test_case in dataset:
        result = run_test_case(test_case)
        results.append(result)

    average_score = mean([result["score"] for result in results])
    print(f"Average score: {average_score}")

    return results
```

The function prints the average and returns the full list of results.